A homebrewing assistant relies on a message thread to hold its conversations and keeps no copy of its own. One day claude-fable-5-1 refuses a long brewing schedule, the backup model picks it up, and that reply pauses before the end.

Here the thread cannot supply the missing piece. When a request uses server-side fallback with Resumable Messages (a Claude Platform beta, header `resumption-2026-10-08`), a message thread doesn't store a response from the fallback model.

If that response pauses, the client resumes with the response's token and the full conversation. The assistant therefore needs the conversation at hand, including the fallback model's blocks. As with any paused turn under server-side fallback, `model` and `fallbacks` stay the same, the model that paused continues, and the resuming request doesn't fall back.